**Old certificate still in service after you wrote new files**

Sometimes the proxy of a Claude Enterprise MCP tunnel goes on presenting the previous server certificate even though you wrote a renewed `tls.crt` and `tls.key` to the install. One cause is fixed by correcting those files. You can identify it in the `mcp-proxy` log, where the expected `TLS certificate reloaded` line is absent and a failure stands with no later reload. That failure reads `reload cert failed`.